**An older sample sets both `ApiKey` and `AuthToken` in the C# object initializer for the Anthropic client. Is that okay to copy into a new project?**

Not with version 13 of the `Anthropic` package. That pattern comes from v12, which sent both values, each in its own header. In v13 a client holds one credential, chosen from `ApiKey`, `AuthToken` and `ClientOptions.Credentials`, and setting a second one throws an `ArgumentException`.

```csharp
// Throws ArgumentException in v13
AnthropicClient client = new() { ApiKey = apiKey, AuthToken = token };
```

Set just the one you authenticate with, for example the token:

```csharp
AnthropicClient client = new() { AuthToken = token };
```

A `null` value doesn't count as a credential.